Partial or invalid JSON in a tool input is something a client must be ready for when those inputs arrive while they are still being written. A parser that assumes complete, valid JSON does not meet that requirement. This duty comes with a Claude API feature that streams tool inputs during their writing, known as Fine-grained Tool Streaming.